**Download Code Artifact Version Content (Compliance API)**

Download Code Artifact Version Content is an endpoint in Anthropic's Compliance API:

```
GET /v1/compliance/apps/code/artifacts/{artifact_id}/versions/{version_id}
```

It streams the content of one version of an Artifact as the response body, in chunks with no `Content-Length`. With `multi_file_format=zip`, a version that has more than one file comes back as a ZIP archive of its files. The exception is a version of a Claude Doc or a Claude Sheet, meaning an Artifact whose `artifact_type` is `claude_docs` or `claude_sheets`.